**We're rolling out Claude Enterprise, and my understanding is that everyone with a seat automatically gets every product and every connector, with no way to narrow that down. Have I got that right?**

That understanding is mistaken. In Claude Enterprise, admins define groups, roles, and capabilities, and these govern exactly which people can use which products and connectors. The products in the plan include Chat, Claude Cowork, and Claude Code, and connectors link Claude to tools such as Gmail, Google Drive, and Slack. Access to each of these follows what your admins configure. This is part of the plan's identity and access controls, which also include role-based access control, single sign-on (SSO), and directory sync (SCIM).